A job on a GitHub pull request that failed before any test ran, or that passed earlier on the same commit, gets a single re-run as a flaky check. A check whose failure lies in code that the pull request touches gets a fix and a push. With no instructions from you, this is how Claude Code's pull request agent, PR Steward, aims to respond to failed checks.